Reading through a session's output, an engineer at a coworking-space chain spots the key for the room-booking service pasted into a log file. She cuts the app's Google Cloud access and interrupts the agent, but the session still shows `running`.

Her agent uses Claude Managed Agents (beta) on Claude Models on Google Cloud (Anthropic managed), where revoking Google Cloud access does not stop an agent. Sending `user.interrupt` was the right first step, and two more remain.

First, the key might be exposed, so she rotates it at the service that issued it, here the room-booking provider. Second, the agent has workflow runs open, which can keep a session `running`. `user.interrupt` ends none of them, so she sends a `user.message` that asks the agent to stop those runs. Only once the session reaches `idle` can she archive or delete it. Bookings that the agent already changed stay changed.